**How a faceted `shared` value renders**

A faceted value in the `shared` block of `differentiation.json` (Anthropic's k12-lesson-differentiation skill) is an object with audience-specific parts:

```
{teacher: …, student: …, stimulus?: [blocks]}
```

On a student page, the `student` facet renders, followed by any `stimulus` blocks. On the teacher page the order differs: any `stimulus` blocks come first, then the teacher facet as plain script, then the student facet as one "Students see" line.